A freelance developer describes his bug to a friend as "haunted": in his client's embedded Zoom meeting, some actions fire twice, and other times an expected update never arrives. Nothing about it seems repeatable.

The Zoom plugin in Anthropic's knowledge-work-plugins repository includes a preflight runbook for the Meeting SDK Web Client View, and its fast decision tree gives this pattern a likely cause. Random event behavior points to listeners that were attached multiple times or detached too early.

The freelancer can trace both ends of each listener's life. The runbook's lifecycle order registers event handlers when the SDK is initialized, and its cleanup step removes listeners and subscriptions during component or app teardown. He checks that no code path attaches the same listener again, and that nothing removes one before teardown. The runbook also advises idempotent handlers to avoid duplicate actions.